Callum manages a modernization project and will spend the afternoon on a train with no connection. He wants to review where things stand and know what to run once he is back at his desk.

The code-modernization plugin for Claude Code produces a one-page report, `REPORT.html`, that works offline. Listed in the changelog for version 1.0.0, it holds four things: the proof, the rules, the map and a next step he can copy. The proof concerns whether the new code behaves like the old, and the rules are the business rules taken from the code. Because the file works without a connection, Callum can open `REPORT.html` on the train, read the findings on one page and copy the next step for later.